A QA tester on an embedded web server notices that two features each work when enabled alone. With both on, one stops working, but its code can still be reached from outside.

In the Claude Security plugin for Claude Code, the Configuration Interaction Audit (stage 3 of the attack-surface-analysis skill) calls this a feature collision. The term means two independently enabled features where the initialization or resource choices of one make the other unusable or unverified while its code stays reachable. It is one of eight interaction patterns that Claude is told to check. The audit targets such implicit interactions because they are joint effects the developer did not intend, and no operator can be expected to know how every option combines with every other.